**I figured turning effort up would make Claude Fable 5.1 more talkative during a long migration job. It got quieter. Am I imagining this?**

You're seeing the default behavior. In long tool-calling turns, Claude Fable 5.1 writes fewer user-facing updates than Claude Fable 5 does, and the difference grows at higher effort and in longer chains of tool calls. Raising effort therefore pushes toward less narration. Users typically notice it in one of two ways: the agent shows nothing for minutes at a stretch, or its last message reports only the final step and leaves out the rest of the task. Start by confirming that your client receives progress updates, because under the default `thinking.display` of `"omitted"` they arrive empty.